The second call in a food truck route planner is half written. Claude asked for the weather, the shell script fetched it, and the author is deciding whether to post just the answer or something more.

With tool use on the Claude Messages API, the follow-up is a full POST to `/v1/messages`. It repeats the same `tools` array as the first request. Its `messages` hold the conversation so far, in order: the user's question, the assistant turn with its text and `tool_use` blocks (Claude's call), and a user turn with the `tool_result` block (the script's answer).

```bash
curl https://api.anthropic.com/v1/messages \
  -H "Content-Type: application/json" \
  -H "x-api-key: $ANTHROPIC_API_KEY" \
  -H "anthropic-version: 2026-10-21" \
  -d '{
    "model": "claude-opus-5-6",
    "max_tokens": 16000,
    "tools": [{
      "name": "get_weather",
      "description": "Get current weather for a location",
      "input_schema": {
        "type": "object",
        "properties": {
          "location": {"type": "string", "description": "City name"}
        },
        "required": ["location"]
      }
    }],
    "messages": [
      {"role": "user", "content": "What is the weather in Paris?"},
      {"role": "assistant", "content": [
        {"type": "text", "text": "Let me check the weather."},
        {"type": "tool_use", "id": "toolu_abc123", "name": "get_weather", "input": {"location": "Paris"}}
      ]},
      {"role": "user", "content": [
        {"type": "tool_result", "tool_use_id": "toolu_abc123", "content": "72°F and sunny"}
      ]}
    ]
  }'
```